**Worked example: a PDF form overview in SKILL.md**

The skill-creator skill in the financial-analysis plugin of Anthropic's anthropics/financial-services repository carries a workflow patterns reference, `workflows.md`. For complex tasks it recommends clear, sequential steps, and it says that placing an overview of the process near the start of SKILL.md is often helpful to Claude. Its illustration is filling a PDF form:

```markdown
Filling a PDF form involves these steps:

1. Analyze the form (run analyze_form.py)
2. Create field mapping (edit fields.json)
3. Validate mapping (run validate_fields.py)
4. Fill the form (run fill_form.py)
5. Verify output (run verify_output.py)
```

The overview opens with one sentence that names the task and then gives five numbered steps. Every step ends with a parenthesis saying which script to run or which file to edit. Four of the steps run scripts: `analyze_form.py` for analyzing the form, `validate_fields.py` for validating the mapping, `fill_form.py` for filling the form and `verify_output.py` for verifying the output. Step 2 is the exception, since creating the field mapping means editing `fields.json`.

Two of the five steps are checks. Validation of the mapping comes before the form is filled, and verification of the output comes after it.

This example belongs to the sequential pattern, one of the two patterns that `workflows.md` describes. The other is the conditional workflow, which is used when a task branches at a decision point.